Remote Control in Claude Code connects a session running on your local machine to the web or mobile app. That machine must be signed in with your claude.ai account, and API keys aren't supported. The `claude remote-control` command accepts `--permission-mode` to set the permission mode the local session starts in, meaning which actions Claude takes without asking:

```bash
claude remote-control --permission-mode acceptEdits
```